**`provider_config` in an External Storage (Claude API, beta)**

`provider_config` is a nested object in the `BetaExternalStorage` response of the Get External Storage endpoint, which describes a bucket in the organization's own cloud account. In Anthropic's example response for an AWS bucket, it holds four fields: `account_id`, `bucket_name`, `region` and `type`, with `type` set to `aws`.

```json
{
  "account_id": "111122223333",
  "bucket_name": "acme-safety-retention",
  "region": "us-east-1",
  "type": "aws"
}
```